`frame-ancestors zoom.us *.zoom.us` is what a Zoom App's Content Security Policy (CSP) must allow for the app to work in the Zoom client's embedded browser. The Zoom Apps architecture reference in the partner-built Zoom plugin, from Anthropic's knowledge-work-plugins repository, states this among the embedded browser's limitations. A second requirement in the same list concerns cookies, which need the attributes `SameSite=None; Secure`.

```
frame-ancestors zoom.us *.zoom.us
SameSite=None; Secure
```